Priya maintains her company's internal tooling and is reading through a search add-on before rolling it out. She wants to know which part of it keeps track of the chat, mail and document tools it can reach, and whether staff are meant to run that part themselves.

That job belongs to the source-management skill, part of the Enterprise Search plugin in Anthropic's GitHub repository anthropics/knowledge-work-plugins. It manages the connected MCP sources, meaning the tools attached through MCP servers that the plugin searches. It has four duties: detecting which sources are available, guiding users to connect new ones, handling source priority ordering, and managing awareness of rate limits. Its front matter answers her second question:

```
name: source-management
user-invocable: false
```

The skill is marked as one that users do not invoke.